Before rolling out Claude Enterprise to her research group, Dr. Okafor jots down two plain questions: does what we type end up teaching the model, and how long does it stick around? She has found conflicting opinions on forums.

Anthropic's own answers are in the Anthropic Privacy Center (privacy.claude.com), in the Commercial Customers collection for the API, the Console, and the Team and Enterprise plans. Four articles there match her questions:

- "Is my data used for model training?"
- "How do you use personal data in model training?"
- "How long do you store my organization’s data?"
- "Data retention practices for Covered Models"

The first pair deals with training, one about customer data and one about personal data. The second pair deals with storage, one about an organization's data and one about retention practices for Covered Models.